# Reply to a Teammate: Why Only the Nightly Sessions Skip Approval

You asked why sessions started from our web app pause for approval while the nightly job's sessions don't, although both use the same agent in Claude Managed Agents (beta) on Amazon Bedrock.

Look at how the nightly job starts its sessions. We updated the agent to `{"type": "always_ask"}`, the policy that holds each call until someone approves it. That update doesn't reach a new session that names an older agent version, or one that overrides the agent's tools. The nightly job passes a tool override, and an override replaces the agent's tools, along with the policies in them.

To fix it, put `{"type": "always_ask"}` inside the override, in the same two places as on the agent:

- the toolset's `default_config.permission_policy` (Java, PHP: `defaultConfig.permissionPolicy`; C#, Go: `DefaultConfig.PermissionPolicy`)
- each per-tool entry in `configs` (C#, Go: `Configs`) that names a different policy, because an entry's policy beats the toolset's

Two more gaps are worth checking. If a coordinator (an agent that lists other agents) includes this one, its new sessions miss the change until the coordinator is updated to name the new version. Sessions that existed before our update are also unaffected. As the final step, archive each of them, including sessions of any coordinator that lists this agent, and start new ones.

For the reporting agent that you're about to build, set `always_ask` in both places in the request that creates it, and repeat it in any session override.